**We use Claude Code through Amazon Bedrock. Can we get fast mode?**

No. Fast mode, the higher-cost, lower-latency configuration you toggle with `/fast`, isn't offered on Amazon Bedrock, and the same goes for Microsoft Foundry and Claude Platform on AWS. On any of those three, running `/fast` returns "Fast mode is not available on this provider".

The supported routes are the Anthropic Console API, Claude subscription plans paying with usage credits, and Google Cloud. Google Cloud has its own conditions, which are set separately for Agent Platform and for Claude Models on Google Cloud (Anthropic managed), and `/fast` works differently there.